**Q: The eval for our Claude app keeps failing answers that look right to me. I assumed the eval is fixed ground truth, so I should tweak the prompt until the grader is happy. Correct?**

No. Those cases belong in the "grader disagreement" bucket, which covers two situations: the model's output looks correct to you but the grader marks it wrong, or the prompt and the grading rubric ask for different things. More content rounds won't address the cause. Fix the grader, then re-grade every variant (each version of the app you have tried so far) in place, using the stored outputs. Before overwriting the old grades, compare them with the new ones to see how many cases moved and whether the ranking of variants changed.